**Ending long Claude tasks with an answer instead of nothing**

An agent on the Claude API can fail at its limit in two ways: it gets cut off mid-task and returns nothing, or it hangs on a stalled call that no warning to the model can fix. Avoiding both takes a visible count that lets the model wrap up in time, plus an outside cutoff held in reserve. The visible count is a signal and the cutoff is a stop; a last-call message combined with a turn cap is one such pairing.